# Auth and Webhook Failures in the Zoom Plugin's Team-Chat Reference

The Zoom plugin is a partner-built Claude plugin for planning, building and debugging Zoom integrations, kept in the anthropics/knowledge-work-plugins repository on GitHub. Among its skills is one named team-chat, which carries a short reference titled "Error Codes (Common Patterns)" at `partner-built/zoom-plugin/skills/team-chat/references/error-codes.md`. That reference sorts common failures into three groups: auth errors, webhook errors and message rendering issues. The first two concern whether an app and Zoom can communicate at all.

## Auth errors

An access token is the credential that an app presents when it calls an API, and scopes are the permissions attached to it. The reference names one error in this group, `Invalid access token`, and gives three common causes. The token may be of the wrong type, meaning a bot token was used for a user API or a user token was used where a bot token belongs. It may be missing scopes. It may also have expired or been revoked.

## Webhook errors

A webhook is an arrangement in which events are delivered to an endpoint, an address that the app exposes. Here the reference describes a symptom and not an error string: no events are received. Three common causes are again listed. The endpoint may not be reachable publicly, verification may be failing, or the setup may involve the wrong event subscription or the wrong app or account.

The two groups show themselves differently. An auth failure is identified by the text `Invalid access token`, whereas the webhook failure is identified by the absence of events. In both groups the reference presents its causes as common patterns, so one symptom leaves several candidates to check.